The `write:plugins` scope is what an Admin API key needs in order to call the Claude API's Remove Plugin Installation Setting endpoint, `DELETE /v1/organizations/plugins/{plugin_id}/installation_settings/{target}`. An Admin API key with that scope is the credential the endpoint accepts for removing an organization-owned Plugin's setting for the organization or for one RBAC Group. The Plugins API that contains the endpoint is available to Claude Enterprise organizations only.